# Runbook: diagnosing `ant` CLI calls to Claude on Amazon Bedrock

Start from a known-good command. Anthropic's `ant` CLI takes a Bedrock bearer token, an alternative to AWS credentials, from `AWS_BEARER_TOKEN_BEDROCK`:

```bash
AWS_BEARER_TOKEN_BEDROCK="your-bearer-token" \
  ANTHROPIC_BEDROCK_REGION=us-west-2 \
  ant messages create \
    --model us.anthropic.claude-opus-5-6 \
    --max-tokens 1024 \
    --message '{role: user, content: "Hello!"}'
```

Claude Opus 5.6 is a Covered Model, so confirm its data retention requirement before running this.

**The request doesn't reach `bedrock-runtime`.** Another setting is probably overriding the region. Unset `ANTHROPIC_API_KEY`, `ANTHROPIC_AUTH_TOKEN`, any `ant` profile chosen with `--profile` or `ANTHROPIC_PROFILE`, Workload Identity Federation variables, and other cloud platforms' settings. Then run `ant auth status` with the same region setting and look for `(active)` on the `Bedrock` row.

**A model numbered 4.6 or lower returns a 400 error.** The CLI defaults to API version `2026-10-21`, which those models don't support on Bedrock. Supply a request body on stdin with `anthropic_version` set to `bedrock-2023-05-31`.

**A beta was sent as a header.** The CLI, like the Anthropic SDK, calls Bedrock's InvokeModel API, and InvokeModel takes beta names from the body's `anthropic_beta` array. Check for the beta's parameter too. Compaction on demand, which summarizes a conversation, pairs the `compact-2026-09-04` beta with a `compaction` parameter. The Python equivalent, on `anthropic[bedrock]<2`, is:

```python
from anthropic import AnthropicBedrock

response = AnthropicBedrock(aws_region="us-west-2").beta.messages.create(
    model="global.anthropic.claude-opus-4-6-v1",
    max_tokens=16000,
    betas=["compact-2026-09-04"],
    messages=[
        {"role": "user", "content": "Name three report types."},
        {"role": "assistant", "content": "Daily, weekly, and monthly."},
        {"role": "user", "content": "Describe the weekly one."},
    ],
    compaction={"type": "summarize"},
)
```

**The next step is an SDK client.** The same variable carries over: the SDK reads `AWS_BEARER_TOKEN_BEDROCK` when resolving credentials from the environment, or the token can be handed to the client directly.